A developer applying a suggested fix needs to know what must keep working if other code relies on the behavior being altered, and a comment naming a second affected location is easier to act on as a full sentence than as a cut-off stub. Anthropic improved both kinds of message in the Claude Code 2.1.273 release, where the two changes are listed under Code Review.